**"Require this computer" for scheduled tasks that use Chrome**

Require this computer is the setting to turn on when a scheduled task in Claude needs Chrome. Scheduled tasks are how Claude runs work on a schedule. For one that depends on Chrome, the user sets it up in Claude Desktop and enables Require this computer there. A task configured this way runs under two conditions: the computer is awake, and Claude Desktop is open.